**How much prompt caching can save**

Prompt caching, the Claude API feature for storing and reusing context within a prompt, lowers both latency and cost. The Claude Cookbook tutorial on prompt caching, published August 14, 2024, stated that fully leveraging it could reduce latency by more than 2x and costs by up to 90%. The 90% figure was an upper bound, and both numbers assumed full use of caching. The tutorial pointed to significant savings for solutions that involve repetitive tasks over detailed content, such as the text of a book.